**Q: First plugin here. Where do I write down the other plugins mine needs?**

Put them in the `dependencies` array of your Claude Code plugin's manifest, `.claude-plugin/plugin.json`. One array can hold both unversioned entries and entries with a version constraint:

```json
{
  "name": "deploy-kit",
  "version": "3.1.0",
  "dependencies": [
    "audit-logger",
    { "name": "secrets-vault", "version": "~2.1.0" }
  ]
}
```

Here the plugin `deploy-kit` has two dependencies. The first, `audit-logger`, is written as a plain string, so any version of it is accepted. The second, `secrets-vault`, is an object whose `version` field holds a semantic-version range, `~2.1.0`, which limits the releases that satisfy it.